A backfill script at an invoicing-assistant company loops over every login in the database and registers each with Anthropic for request attribution. The developer expects to rerun it safely if it stops halfway.

Two things need changing. First, the unit for a user profile is the customer: a company that is a customer gets one profile, not one for each person there. A twelve-person accounting firm is a single registration. Second, `POST /v1/user_profiles` on the Claude API isn't idempotent, so the script can't treat a repeat call as a lookup. It returns an ID starting with `uprof_`, which belongs on the company's customer record.

```python
profile = client.user_profiles.create(
    name="Example Corp",
    external_user_details={"reference_id": "cust-123"},
)
```

After this Python SDK call, the script saves `profile.id` and skips any company that already has one stored.